“Account limit reached” is scoped to one cloud, the one that you selected in Claude Platform's Verification Portal. Your organization can't link any more accounts there until you contact your account team or Anthropic support. The message may also appear when you click **Next** while granting access again to an account that is already linked. In that case, contact Anthropic support and tell them that the account is already linked.